**Q: Where does Claude actually run things in a Managed Agents session? Can it touch files and run commands, or does it only return text?**

It does much more than return text. In a Claude Managed Agents session, which is one run of an agent started from your application, Claude works inside an isolated container. There it has full file system access, it can execute bash commands, and it can search the web. The container follows the sandbox environment that you configured, including its packages and network controls. In a website optimization task, for instance, Claude can run an audit on a mounted codebase and then compress images, inline CSS and defer scripts, all within that container.